**ActiveCampaign connector: custom-field, profile and phone-only tools**

The ActiveCampaign connector for Claude includes two tools for contact custom fields, as named on its Claude marketplace listing:

```
list_contact_custom_fields
get_contact_custom_field
```

The listing also names two other tools, which come first in its tool list:

```
get_profile
is_phone_only_contacts_enabled
```

All four sit alongside the connector's contact, tag and list tools, within a total that the listing gives as 390+.